After an hour of hunting for a "create key" button, the backend developer of a language-learning app gives up. The app reaches Claude through Claude Models on Google Cloud (Anthropic managed), and the goal is a weekly digest of account events.

No such key needs to be made. The digest would read the Activity Feed of the Compliance API, and organizations on this platform don't create a Compliance Access Key or an Admin API key for it. They read the feed, and call the Safety Cases API, with the platform's own credentials and its base URL. One detail is specific to Google Cloud: the base URL is used without the workspace.

Claude Platform on AWS follows the same pattern, with that platform's base URL and credentials replacing the keys. Sending a key in `x-api-key` to `https://api.anthropic.com` is the route for organizations that hold one of the two key types.